Now and then, a conference app reports "no handout generated" even though the Claude agent said it had finished writing one. The Java backend looks for the handout the instant the run goes quiet, and when a developer checks by hand shortly afterwards, the file is there.

This timing is expected in Claude Managed Agents (beta). After a session goes idle, its output files can need a few seconds before they show up in the session-scoped file list, which the Anthropic Java SDK fetches like this:

```java
var page = client.beta().files().list(FileListParams.builder()
    .scopeId(session.id())
    .addBeta("managed-agents-2026-04-01")
    .build());
```

A listing taken immediately at idle may therefore lack the handout. The backend can wait a few seconds and repeat this call before it tells the organiser that nothing was produced.